The stakeholder-update skill, one of the skills in Anthropic's Product Management plugin, has a fallback for the case where no tools are connected. Claude is told to ask the user directly for four things: what was accomplished since the last update, the current blockers or risks, the key decisions made or needed, and what is coming next.